The `/seo-audit` skill in Anthropic's marketing plugin, published in the GitHub repository anthropics/knowledge-work-plugins, includes a technical checklist for search engine optimization (SEO). The checklist evaluates eight foundations that affect a site's crawlability and rankings: page speed, mobile-friendliness, structured data, crawlability, broken links, HTTPS, Core Web Vitals signals, and indexation. It is the fourth step of the skill's audit process, coming after keyword research, the on-page audit and content gap analysis.